**Claude Code in the terminal and in the Code tab of Claude Desktop under the BAA**

Claude Code in the terminal (via Claude Enterprise sign-in) and Claude Code in the Code tab of Claude Desktop are each eligible under Anthropic's Business Associate Agreement (BAA) by either of two routes. One route is the HIPAA configuration, which the Primary Owner applies to Claude Code (local mode) and Cowork (local mode) as a step separate from enabling HIPAA. The other route is zero data retention (ZDR), which is for qualified accounts only.